A backend developer at a bookshop chain is designing a database table to record token consumption for each run that reorganizes the store assistant's memory. She needs to know how many columns to create and what type they should be.

Those runs are dreams in the Claude API's Dreams API (beta, header `dreaming-2026-04-21`), and each dream reports its token counts in a `usage` object. That object has four number fields, all in int32 format: `input_tokens`, `output_tokens`, `cache_creation_input_tokens`, and `cache_read_input_tokens`. Four integer columns cover them. On a `pending` dream, all four read zero:

```json
"usage": {
  "cache_creation_input_tokens": 0,
  "cache_read_input_tokens": 0,
  "input_tokens": 0,
  "output_tokens": 0
}
```

Since the Dreams API is in research preview, response shapes may change without the deprecation period that stable endpoints get.